Turning fast mode on with `/fast` while Claude is working in Claude Code takes effect at a point that depends on how the turn began. If the running turn started at standard speed, fast mode (the higher-speed, higher-cost configuration) applies from your next turn. If the turn started in fast mode and you are turning it back on, the turn returns to fast mode from its next request. When Claude Code also switches your model as fast mode comes on, it uses the new model from its next request in the running turn.